General reasoning instructions are a prompting technique for current Claude models (Claude 4.6 and later, plus Claude Haiku 4.5). The prompt asks for careful thought in broad terms, for example "think thoroughly," and leaves out a hand-written sequence of steps. This often yields better reasoning than a prescriptive plan, because the reasoning these models produce frequently goes beyond what a person would have laid out for them.